**Q: I assumed the sample abbreviations in Anthropic's clinical-trial-protocol skill were all regulatory jargon, with nothing about lab values or data systems. Is that so?**

That's mistaken. The example list in Step 4 of the skill, found in the anthropics/healthcare GitHub repository, also covers clinical, laboratory and data terms. Lab entries include ALT (Alanine Aminotransferase), AST (Aspartate Aminotransferase), ANC (Absolute Neutrophil Count) and CrCl (Creatinine Clearance). LVEF (Left Ventricular Ejection Fraction) and QTc (Corrected QT Interval) are there, as are PK (Pharmacokinetics) and PD (Pharmacodynamics). On the data side it lists CRF (Case Report Form), eCRF (Electronic Case Report Form) and EDC (Electronic Data Capture). All of them are examples, since the list Claude finally writes must be specific to the protocol.